**A Slack channel ID alone can't find a Claude Tag channel**

To narrow a channel list to one Slack channel, you need the Slack workspace ID as well, because List Slack Channels requires it. In the Claude Tag API, a Claude Enterprise beta, the pair is written `SlackWorkspaceID` and `SlackChannelID` in C# and Go, `slackWorkspaceID` and `slackChannelID` in PHP, and `slackWorkspaceId` and `slackChannelId` in Java. Finding a workspace through List Slack Workspaces takes the first one only. The query parameters themselves are `slack_workspace_id` and `slack_channel_id`.